`Font`, `PatternFill` and `Alignment` are the three classes from `openpyxl.styles` that the xlsx skill in the excel-demo of anthropics/claude-agent-sdk-demos uses to format cells. They are assigned to a cell's `font`, `fill` and `alignment` attributes respectively. Column width is handled separately, through `sheet.column_dimensions`:

```python
from openpyxl.styles import Font, PatternFill, Alignment

sheet['A1'].font = Font(bold=True, color='FF0000')
sheet['A1'].fill = PatternFill('solid', start_color='FFFF00')
sheet['A1'].alignment = Alignment(horizontal='center')

sheet.column_dimensions['A'].width = 20
```

In this code, `sheet` is an openpyxl worksheet such as the one returned by `wb.active`.